**Q: Which header does `ant --workspace-id` actually set, and is the environment variable any different?**

As a global flag of the Claude API's `ant` CLI, `--workspace-id` sends a `wrkspc_...` ID in the `anthropic-workspace-id` header. It is meant for API keys scoped to the organization. Setting `ANTHROPIC_WORKSPACE_ID` does the same thing, so these two are interchangeable:

```bash
ant models list --workspace-id wrkspc_...
ANTHROPIC_WORKSPACE_ID=wrkspc_... ant models list
```

Admin API commands are the exception to watch for. They define their own `--workspace-id`, and there the value names the workspace that the command manages. Read the flag according to the kind of command it's attached to.